# Five self-check questions on the Claude Admin API

**1. You log in again to an existing `ant` CLI profile named `admin`. Which base URL does the profile hold?**
The one from its first login. Set it directly with `ant profile set base_url https://api.anthropic.com --profile admin`.

**2. You finish work with an interactive `org:admin` OAuth token, and `admin` is your only profile. How do you drop the elevated access?**
Run `unset ANTHROPIC_AUTH_TOKEN`, followed by `env -u ANTHROPIC_BASE_URL ant auth logout --all`. That logout wipes all profiles and credentials. With another profile available, use `ant profile activate` on the one that was active before the login, or on a different one if none or `admin` was marked. If you unset `ANTHROPIC_BASE_URL` for the session, restore it or close the shell, since calls skip that proxy or gateway in the meantime.

**3. A GitHub Actions job writes its JWT to the identity token file once and starts three processes that use workload identity federation. What is wrong?**
GitHub Actions tokens include a `jti` claim, and such a JWT is accepted a single time by default. Each new process and each refresh needs a fresh one in the file. For several `ant` commands, a federation profile avoids the problem by saving the access token.

**4. After moving to API version `2026-10-21`, should `rate_limits.list(group_type=...)` change?**
No, the `group_type` query parameter stays. The response is what changed: organization and workspace rate limits report `group.type`, both when listed and when a workspace's limits are set.

**5. On `2023-06-01`, an API key shows `workspace_id: null`. Is it an all-workspaces key?**
It may be, or it may sit in the Default Workspace. Both return `null` there. The `scope` field on `2026-10-21` distinguishes the two cases.